The model IDs for Claude Sonnet 4.6 come in two forms, depending on the platform:

| Platform | Model ID |
| :---- | :---- |
| Claude API | `claude-sonnet-4-6` |
| Microsoft Foundry | `claude-sonnet-4-6` |
| Claude Platform on AWS | `claude-sonnet-4-6` |
| Claude Models on Google Cloud (Google managed) | `claude-sonnet-4-6` |
| Claude Models on Google Cloud (Anthropic managed) | `claude-sonnet-4-6` |
| Amazon Bedrock (bedrock-runtime) | `global.anthropic.claude-sonnet-4-6` |

Amazon Bedrock (bedrock-runtime) is the one platform where the string differs from the Claude API ID.